**Which label means access is in place?**

Terms are accepted in the Verification Portal, but the confirmation of access appears somewhere else, in the Claude Console. A Claude Platform company that has accepted the terms for Enterprise Frontier Safeguards (EFS, in beta), which also cover Enterprise Data Controls, visits platform.claude.com/settings/programs and looks at what the **Programs** page displays. The label that confirms access is **Configure**.